Running out of iterations does not discard a batch turn's work in the Claude API. When the loop executing server tools hits the per-turn limit, the content produced so far comes back and a follow-up request carrying it picks the turn up again. If Resumable Messages (beta) was enabled on the request, the continuation belongs in a later batch and includes the resumption token as well as the paused content. The signal to watch for in either case is `stop_reason: "pause_turn"`.